**Q: We score vendor proposals against our own checklist, and it's slow. I've built a few agents before, so I just need the recipe. What does the Agent SDK workshop map to this job?**

The matching idea in Anthropic's Agent SDK workshop (anthropics/agent-sdk-workshop) is Vendor review, an agent that evaluates a vendor proposal against internal criteria.

The mapping is short. It uses one tool category, `knowledge`, and two sub-agents, `verifier` and `classifier`. Among the ten ideas that work with the workshop's existing tool library, Vendor review is the only one with a single tool category; each of the others uses two or three.